**`isolation: "worktree"` for forks in Claude Code**

`isolation: "worktree"` is a value that Claude can pass when it spawns a fork through the Agent tool in Claude Code:

```text
isolation: "worktree"
```

A fork is a subagent that inherits the entire conversation so far instead of starting fresh. With this value passed, the fork's file edits are written to a separate git worktree instead of your checkout. The files you are working on in the checkout therefore don't receive those edits while the fork works.